**`run_research_session` as a test harness**

`run_research_session` is the example agent loop in the Claude Cookbook's Python notebook on context engineering. It returns `token_trajectory`, `events` and `tool_counts`, which support tuning the Claude API's compaction, tool-result clearing and memory tool. Run the agent under a handful of configs, plot the trajectories side by side, and measure what matters to you: task quality, latency, token spend. With `combo_run` holding one run's results, the fields are read like this:

```python
peak = max(t for _, t in combo_run.token_trajectory)
n_memory_calls = combo_run.tool_counts.get("memory", 0)
for ev in combo_run.events:
    if ev["kind"] == "compaction":
        print(ev["turn"], ev["summary"])
```